A C# program might already have a Claude API client and want some calls to carry different headers, such as another `anthropic-workspace-id` value, without affecting the rest of its calls. The Claude C# SDK handles this by copying the client and giving only the copy the new `ExtraHeaders`. Requests made through the original behave as before. The copying method is `WithOptions`.

```csharp
var otherWorkspace = client.WithOptions(options => options with
{
    ExtraHeaders = new Dictionary<string, string> { ["anthropic-workspace-id"] = "wrkspc_other" },
});

var message = await otherWorkspace.Messages.Create(new MessageCreateParams
{
    Model = "claude-opus-5-6",
    MaxTokens = 1024,
    Messages = [new UserMessageParam { Content = "Hello" }],
});
```